**Say a tool returns something surprising halfway through a task. Can Claude reconsider at that point, or was all its reasoning done up front?**

It can reconsider. When a Claude model that supports thinking, such as `claude-opus-5-6`, is using tools, reasoning isn't confined to the opening of the response. Claude can also think after each tool result comes back, a behavior called interleaved thinking. Picture an agent that runs a test suite and gets an unexpected failure: Claude can reason about that output before it takes its next step. As with all thinking on Claude Platform, this reasoning is kept apart from the answer. Note that the thinking blocks are required when you return tool results to the Messages API.